**Q: Which employment-legal commands do I use when someone is being hired, being let go, or brought on under some arrangement I'm not sure how to classify?**

Anthropic's Employment Counsel Plugin (`employment-legal`, from the anthropics/claude-for-legal repository) has a skill for each of those situations:

```
/employment-legal:hiring-review
/employment-legal:termination-review
/employment-legal:worker-classification
```

The first, `hiring-review`, reviews the offer letter and restrictive covenants and runs a jurisdiction check. The second, `termination-review`, reviews a termination and detects high-risk flags. The third, `worker-classification`, classifies a proposed worker engagement and flags misclassification gaps. Under the plugin's README, what each skill returns is a draft for a lawyer to review and verify.